**Q: I'm starting bar prep and have no idea how to organize the months ahead. Is there anything in Anthropic's legal plugins that will lay out a schedule for me?**

Yes. The Law Student plugin in Anthropic's GitHub repository anthropics/claude-for-legal includes a skill called `study-plan`. It builds or updates a long-term study plan for the bar exam or for other exam prep. The plan is divided into phases, weights subjects by how weak you are in them, and sets a daily session schedule that adapts to the session history kept in a file named `study-plan.yaml`. You invoke it like this:

```
/law-student:study-plan
```

The skill is meant for requests such as "build a study plan", "plan my bar prep", "schedule my studying" or "how should I study for [X]".